The Claude Console is where MCP tunnels, federation rules and service accounts are managed on Claude Platform, where MCP tunnels are in research preview. Because admins can change all three from there, enabling SSO (single sign-on) for the organization is a recommended hardening step. With SSO enabled, the session controls of the organization's identity provider are enforced on those admins.